Imagine checking which `model` setting applies to a Slack channel in Claude Tag when the channel stores none of its own. The stored settings won't tell you, because the channel inherits the value. Terraform's data sources for one Claude Tag channel or one workspace can read the settings as they apply after inheritance instead. Ask for that view with `include_inherited = true`. The Claude Tag API is a beta for Claude Enterprise organizations only.